Before his analysts connect a document review tool to Claude, a fund operations manager asks a cautious question: what can it remove? In the Kolena connector for Claude, which codifies repeated document reviews into Agents, exactly one of the 20 listed tools is a delete tool, `kolena_delete_prompt`. No delete tool is listed for Agents, folders or runs.

That tool belongs to a group of four that handle prompts:

```
kolena_create_prompt
kolena_update_prompt
kolena_delete_prompt
kolena_run_prompts
```

By their names, they create a prompt, update one, delete one and run prompts. The first three names use the singular "prompt", while `kolena_run_prompts` is plural. The manager's answer is that prompts are the only objects with a delete tool in Kolena's Claude marketplace listing.